**Q: I read that Workload Identity Federation on Claude Platform blocks replayed tokens by default. Our provider's JWTs have no `jti`, though. Are we covered?**

Those tokens fall outside the check. Anthropic's replay protection depends on the `jti` claim, the JWT's identifier. An assertion (the JWT you exchange for an access token) that carries `jti` can be exchanged only once for each issuer, and a second exchange with the same `jti` is rejected as a replay. An assertion without the claim is not subject to this single-use rule.

The issuer's `check_jti` field controls the check and is enabled by default. To benefit from it, have your provider include `jti` and leave `check_jti` on. Each exchange then needs an assertion whose `jti` hasn't been exchanged before for that issuer.